Someone who has visibility, citation and AI bot traffic data in Profound and wants to reach it from inside Claude can use a plugin made for that job. It appears in the Claude marketplace under the name Profound. Its entry there says that it pulls visibility, citation and AI bot visit data and makes all of a user's Profound data available directly from Claude.